Kenji leads accounts payable at a company where every conversation happens in Microsoft Teams. A friend at another firm, which uses Slack, recommended Anthropic's finance plugin, and Kenji wants to know whether the messaging side applies to his team too.

Messaging falls under the plugin's chat category, which plugin files write as the placeholder `~~chat`, standing for whatever chat tool the user connects. In the finance plugin of Anthropic's `knowledge-work-plugins` GitHub repository, Slack is the included server for that category, and Microsoft Teams is listed as another option. Kenji's friend therefore has an included server for her tool, while Teams is named as an alternative and is not among the included servers. Because the plugin describes workflows by category and any MCP server in a category works, a Teams MCP server could fill the `~~chat` role.